An event planner imported her claude.ai history into Claude Desktop on third-party (3P), then added venue brochures under **Files** on the page of an imported project. Only later did she notice that the project duplicates one she already had. She expects to add every brochure a second time after combining them.

In Claude Desktop 20.3155.0 or later, she doesn't have to. When she clicks **Merge into existing**, which moves the duplicate's chats and sessions into her existing project and removes the duplicate, the folder with the files that she added herself under **Files** moves to the existing project.

Files that the import brought are handled differently. They stay in the duplicate's folder, which the merge adds to the existing project only in 20.10192.0 or later, and only if it holds files.